**"Couldn't check any sessions" showed up next to a limit warning on our risk detection page (self-hosted Managed Agents). How do we recover, and how do we avoid it tomorrow?**

"Risk detection limit reached" means that risk detection hit its daily spend limit, and **Couldn't check any sessions** can appear on the page in the same situation.

To recover, wait for the limit to reset at 12:00 AM UTC. Once it has reset, click **Run check**, or let the daily check run on its own.

To stay under the limit in the future, ask an administrator to select fewer agents for risk detection. Keep in mind that a check that reaches the spend limit sends no email about flagged sessions.